`start.sh` is the entry script of the Sentry triage quickstart for Claude Managed Agents, found at `managed-agents/sentry` in the anthropics/claude-quickstarts repository. It installs or updates the Claude Code Sentry plugin and then launches the guided setup. The script also writes `.claude/settings.json`, the file that enables the plugin at project scope.

```bash
cd managed-agents/sentry
./start.sh
```